**How modernize-assess finishes**

The modernize-assess command of the code-modernization plugin ends by refreshing the report at `analysis/$system/REPORT.html` for the assessed system `$system`:

```
python3 "${CLAUDE_PLUGIN_ROOT}/scripts/build_report.py" $system
```

This refresh is treated as a convenience. If the script fails or `python3` is missing, Claude says so in one line and carries on. It then tells the user that the assessment is ready and that the next step is `/code-modernization:modernize-map $system`.